**`display:` and `display_` in Ruby**

`display:` is the key to write when a plain Ruby hash supplies the `thinking` parameter of a Claude Messages API request. The typed Ruby class names the same field `display_`, ending in an underscore. Under either spelling, the field sets which text the thinking blocks hold, and it goes with the `"adaptive"` and `"enabled"` thinking types. A hash looks like this:

```ruby
thinking = {type: "adaptive", display: "summarized"}
```